**Q: My manager says more effort always means a better long document, so we should default Claude Fable 5.1 to `xhigh`. Agree?**

Not without measurements. The recommended starting effort level for Claude Fable 5.1 is `high`, and the simplest approach is to run long single-request deliverables there. At `xhigh`, and especially at `max`, the model can think for longer before it begins the reply. On something like a full rewrite of a long document, it might draft much of the text in its thinking and then write it a second time as the answer. You wait longer and pay for more output tokens. Run your own documents at `high` first, compare them with `xhigh` or `max`, and move up only where you've measured a gain in quality.